Business rules rarely hold still, and an operations lead at a subscription meal service worries about that. His company revised how it counts a cancelled order last month, and he wonders whether an AI agent would keep answering by the old rule. Jedify, a Claude marketplace plugin that provides a governed context layer over an organization's data and knowledge, makes a claim on this point. Its listing states that the context stays synchronized as the organization's data and business logic change. According to the listing, this synchronization helps agents deliver more accurate, consistent and trustworthy results, and it applies across both analytical and agentic workflows. The claim covers changes of two kinds, in the data and in the business logic, and the revised cancellation rule is an example of the second. The claim is the listing's own.